Selecting **Tool results** in the Claude for Government **Telemetry content capture** setting adds no tool output unless tracing is also turned on. **Full requests and responses** has no such dependency and can include tool output either way. Tracing links the events that belong to a single request, and the message and tool content in a trace is limited to the capture categories an administrator has selected. The switch is **Telemetry traces**, which is in beta, starts off, and covers all products, including Claude Desktop from version 1.22209.0 onward.